**Billable code execution features: who can be charged**

Billable code execution features are excluded from customer billing in Claude Platform linked billing (beta). A Claude API request that uses them and bills a linked customer's organization gets `400 invalid_request_error` with no error code. To run it, authenticate as your app's operator service account and bill the request to yourself. That route is closed to an organization that Anthropic has limited to billing customers, since it can't pay for its own requests.